**`getVideoMetadata` and `updateVideoMetadata` (Zoom Events API)**

`getVideoMetadata` and `updateVideoMetadata` make up the Videos tag of the Zoom Events API as listed by the partner-built Zoom plugin for Claude. `getVideoMetadata` retrieves the metadata of a specific video with GET, and `updateVideoMetadata` changes it with PATCH. The only path parameter is `{videoId}`; neither call includes an event ID or a hub ID in its path.

```
GET   /zoom_events/videos/{videoId}/metadata
PATCH /zoom_events/videos/{videoId}/metadata
```